**Q: I've built plenty of company profiles, and fiscal-year numbers go stale fast. I assume the S&P Global IB/M&A tear sheet adds a trailing-twelve-months column?**

Yes, provided the data is available. The Financial Summary defined by S&P Global's tear-sheet skill (anthropics/financial-services) uses three actual fiscal years as column headers. When LTM (last twelve months) data exists, Claude adds an LTM column to the right of the most recent fiscal year and labels it "LTM [quarter end date]", for example "LTM Q3 2025". The skill's reasoning matches yours: bankers work off LTM for valuation cross-checks, and a view limited to fiscal years can be 6+ months stale.